Trust in where a community skill comes from is the condition that the Legal Builder Hub plugin's README sets for enabling auto-update on it. The setting is made skill by skill, and until the user turns it on it stays off. The README's note reads: "Auto-update is off by default. Turn it on per-skill if you trust the source." The Legal Builder Hub is in Anthropic's claude-for-legal repository on GitHub.